**Choosing how Zoom video is rendered in the browser**

A developer deciding how to render video with the Zoom Video SDK for Web has several options. For direct streaming there is WebRTC mode, while the default is WebAssembly mode. Canvas rendering and video element rendering complete the list. The Zoom plugin, a partner-built plugin in the anthropics/knowledge-work-plugins repository, groups these four under "Rendering Modes" in its Video SDK Web reference.